The gap list of the `claim-chart` skill, in Anthropic's claude-for-legal litigation-legal plugin, names elements with thin or no evidence and frames them by posture. For a plaintiff, the skill says, they defeat the complaint's plausibility (Iqbal/Twombly), the opposition to a motion for summary judgment (MSJ), or the case at trial, and should be closed before the next motion. For a defendant they are MSJ targets and the directed-verdict motion, since the plaintiff has to prove each element. Before discovery they set priorities: the depositions, document requests and interrogatories that turn a gap into `supported` or confirm `none`.